**A colleague told me I need a VAT certificate to get a Claude billing address that's different from my card's. We're a US business and don't have one. Are we stuck?**

You aren't stuck, because the VAT registration certificate is the requirement for non-US customers. As a US customer, you verify your primary business location with state of incorporation, business license, or tax ID documentation. Contact Anthropic's Support team, ask for a billing address that differs from your payment method address, and include that documentation. The address you request should be the primary place of business receiving the product. Once it is verified, it won't automatically update when you change payment methods on your Claude account.